"Why did my expenses go up this month?" is one question a business owner can put to Claude after pulling up profit and loss or cash flow and spotting something odd. The owner can likewise find out who is late paying an invoice, get a drafted reminder email, and see if there is enough cash for payroll and bills. All of this runs through the QuickBooks in Claude plugin.